**Q: I work in consulting and I'm new to all this. A friend told me that Anthropic's webinar on Claude for Excel and Claude for PowerPoint is only meant for bankers. Is that true?**

No, it is pitched more widely than that. In the webinar "How to transform work with Claude for Excel and Claude for PowerPoint," Anthropic said that Claude was now purpose-built for the workflows that matter most to "finance analysts, consultants, and many more." Consultants are named directly. Anthropic credited this to what it called significant new improvements, giving four as examples: Claude Opus 4.6, Cowork, Claude for Excel and Claude for PowerPoint. The featured speakers do come from finance, from RBC Capital Markets and D.E. Shaw, which may be where the impression started.